Mei, a platform engineer, got the agent sandbox example working on her laptop and now wants it on the company cluster. She asks whether she can point it at the cluster unchanged.

She cannot. The OpenShell self-hosted sandbox demo for Claude Managed Agents (anthropics/claude-quickstarts, `managed-agents/self-hosted-sandboxes/openshell`) uses OpenShell's Docker driver and has only been run there. Moving it to OpenShell's Kubernetes or MicroVM driver requires changes to the demo, for two reasons.

First, both of those drivers use `/sandbox` as the working directory and do not use the image's `WORKDIR`. That matters here, since the demo's policy lets a sandbox write only under `/workspace` and `/tmp`.

Second, a cluster pulls the image from a registry, whereas the demo's `start.sh` builds the image on the host. For Kubernetes, Mei has to make the image available in a registry her cluster can pull from.